**Adding messages to a tool runner's history in TypeScript**

Suppose a tool-using conversation is being driven by the beta tool runner of the Anthropic TypeScript SDK, and you want extra context, or a user turn paired with an assistant turn, to become part of the history. List the message objects one after another as separate arguments. The call that takes them is `BetaToolRunner.pushMessages()`, available on the runner that `anthropic.beta.messages.toolRunner()` creates.

```ts
runner.pushMessages(
  { role: 'user', content: 'Orders from Friday count as last week.' },
  { role: 'assistant', content: 'Understood, I will include Friday.' },
);
```